Replacing the GitHub token on a repository that is already mounted on a Claude Managed Agents (beta) session takes two PHP SDK calls. First, list the session's resources and pick out the ID of the repository, which has the type `github_repository`. Second, send the new token as `authorizationToken`, together with that ID and `sessionID`, to `$client->beta->sessions->resources->update`.

```php
$listed = $client->beta->sessions->resources->list($session->id);
foreach ($listed->data as $entry) {
    if ($entry->type === 'github_repository') {
        $client->beta->sessions->resources->update(
            $entry->id,
            sessionID: $session->id,
            authorizationToken: 'ghp_your_new_github_token',
        );
    }
}
```